**Q: My service account key is scoped to the whole organization, not one workspace. How does Terraform know where my agents belong?**

You tell it with `workspace_id`. When a provider block in Anthropic's Terraform provider authenticates to the Claude API with a personal or service account key that is scoped to the organization, the block's `workspace_id` argument determines the workspace, and the credential doesn't.

This reverses the usual arrangement, where the credential determines the workspace and `workspace_id` makes the provider stop if the credential acts in a different one. With your key the value selects the destination, so confirm that it's the workspace you intend. Keep the key itself out of the provider block, because anything written there also ends up in plan files.